**We tag stored Claude replies with the model ID from our request config. Still accurate once `fallbacks` is set?**

Not reliably. Server-side fallback, the Messages API beta that reruns a refused request on another model, names the model that answered in the response's `model` field. When a fallback model wrote the reply, that value differs from the one you requested, so take the tag from the response. The Python SDK exposes it as `response.model`:

```python
client = anthropic.Anthropic()

response = client.beta.messages.create(
    model="claude-opus-5-6",
    max_tokens=1024,
    fallbacks="default",
    messages=[{"role": "user", "content": "How do I prevent buffer overflows in C?"}],
    betas=["server-side-fallback-2026-07-01"],
)
print(response.model)
```

Although this request asks for `claude-opus-5-6`, the printed ID is the fallback model's whenever the fallback supplied the answer.